Devesh is the only application security engineer at a small payroll startup. He needs a way to check the company's code for flaws and get from a finding to a fix quickly.

According to Anthropic, teams use Claude Security for this work: they scan their codebases with it and then review the patches it suggests. A patch is a code change that fixes a flaw, and here the team reviews each suggested one. Anthropic announced that its webinar "The State of Cybersecurity: What Frontier AI Changes for Security Leaders," scheduled for Nov 5, 2026, 9:00–9:30 AM PT, would show how teams do this, so that attendees could start fixing vulnerabilities right away. The announced takeaways also included practical first steps for managing vulnerabilities with Claude, from scanning code to reviewing suggested patches.